**Reading connector requests and seeing the decisions on them**

In a Claude Enterprise organization, viewing connectors and connector requests is possible with a Compliance Access Key, provided that it has the `read:compliance_org_data` scope. The reads go through the Admin API's Connectors API, which is in beta for those organizations. To see what Enterprise Admin API keys approved, denied, or blocked, look in a different place: the Compliance API Activity Feed keeps a record of those actions.